To find out who is speaking in a meeting embedded with the Zoom Meeting SDK for Web Client View, an app reads an array of `{userId, userName}` objects sent by the `onActiveSpeaker` event. To track connection quality, it reads a `level` between 0 and 5, counted as good at 3-5, normal at 2 and bad at 0-1. That level comes with a `userId` and `type: 'uplink'` in the `onNetworkQualityChange` event.

```javascript
ZoomMtg.inMeetingServiceListener('onActiveSpeaker', (data) => {
  // [{userId: number, userName: string}]
  console.log('Active speaker:', data);
});
```